Renee organizes an online conference and has asked her developer for a Windows app that broadcasts talks to an outside streaming service, brings an external stream in, shows live text of what speakers say, and splits attendees into subsessions.

The Zoom Video SDK for Windows has a helper class for each request, according to the Windows API reference in the partner-built Zoom plugin (anthropics/knowledge-work-plugins). RTMP live streaming is handled by `IZoomVideoSDKLiveStreamHelper`, and an incoming live stream by `IZoomVideoSDKIncomingLiveStreamHelper`. Live transcription belongs to `IZoomVideoSDKLiveTranscriptionHelper`. Subsessions have two classes, `IZoomVideoSDKSubSessionHelper` (the subsession helper) and `IZoomVideoSDKSubSessionManager` (the subsession manager).

The same helper list includes three more that her developer may meet: `IZoomVideoSDKRTMSHelper` for real-time media streams, `IZoomVideoSDKNetworkConnectionHelper` for network connection, and `IZoomVideoSDKCRCHelper`, described as the CRC helper.